Claude Opus 4.6 went from 45.3% to 61.6% accuracy, and Claude Sonnet 4.6 from 33.3% to 46.6%, when Anthropic turned on dynamic filtering (filtering search results with code before they reach the context window). Anthropic published these figures on February 17, 2026. The task behind them asks an agent to move through many websites and track down a single piece of information made deliberately hard to locate online, and the benchmark is called BrowseComp.